**Data retention exemption on AWS and Anthropic-managed Google Cloud**

The data retention exemption allows an organization that already has Legacy zero data retention (Legacy ZDR) to use supported Covered Models, the models that require data retention, under Legacy ZDR. On Claude Platform on AWS and Claude Models on Google Cloud (Anthropic managed), an eligible organization receives it once it is set to internal use. After approval of the Enterprise Frontier Safeguards (beta) application, the Anthropic account team or support sets that value.